Session volumes hold the `/workspace` files of sessions in a Docker Compose deployment of self-hosted Claude Managed Agents, and releases 0.16.x and earlier don't mount them. Rolling back to such a release has two effects. Files from before the rollback are absent from `/workspace`, and anything written afterward lasts only until the sandbox stops. The volumes themselves remain on disk, so the earlier files can be copied from them.